NOT_ALLOW_CROSS_JOIN, code `4011`, is a connection error of the Zoom Meeting SDK for Web that means a cross-account join was blocked. The error-code reference in the Zoom plugin, a Claude plugin for planning, building and debugging Zoom integrations, gives the solution as "Publish app on Marketplace (see 6.1 ToS)". The code sits in the 4000-4999 range, which covers connection status.